Token acquisition is the one thing that changes when a Claude API workload runs on Azure Kubernetes Service (AKS) with Entra Workload Identity rather than on a VM or App Service with a managed identity. What reaches Anthropic stays consistent: a JSON Web Token (JWT) from the tenant-specific Microsoft Entra issuer that identifies the managed identity by its object ID. In either case, look for that object ID in two claims, `oid` and `sub`.